**Stack indicators in claude-automation-recommender**

During codebase analysis, the `claude-automation-recommender` skill in Anthropic's claude-code-setup plugin links what Claude finds to what it recommends. Language and framework (from package.json, pyproject.toml and import patterns) inform hooks and MCP servers. A React, Vue, Angular or Next.js frontend informs Playwright MCP and frontend skills. An Express, FastAPI or Django backend informs API documentation tools. Prisma, Supabase, Convex or raw SQL inform database and backend MCP servers. External APIs such as Stripe, OpenAI and AWS SDKs inform context7 MCP for docs.